Seven tools cover sandboxes, campaigns, journeys, channel configurations and loyalty challenges in Adobe Journey Optimizer (AJO). Campaigns have `ajo_list_campaigns` and `ajo_get_campaign`, while journeys have `ajo_list_journeys` and `ajo_get_journey`. The remaining three are `ajo_list_sandboxes`, `ajo_list_channel_configurations` and `ajo_get_loyalty_challenges`. These tools come from an AJO MCP server that is in beta, and they are named in the Claude marketplace listing for the Adobe Journey Optimizer plugin.